# How Claude Code's Bash tool changed in autumn 2025

Claude Code runs shell commands through its Bash tool, also called the BashTool. Five releases between September 23 and October 20, 2025 changed how those commands were matched against permissions, started, typed, kept alive and contained.

Permission matching came first. A Bash permission rule is a pattern that is compared with the command Claude wants to run. Version 1.0.123 (September 23, 2025) taught these rules to support output redirections when matching. From that release, the rule on the first line below matched the command on the second:

```
Bash(python:*)
python script.py > output.txt
```

Two days later, version 1.0.124 (September 25, 2025) addressed shell startup. It added the environment variable `CLAUDE_BASH_NO_LOGIN`, which made the BashTool skip the login shell when the value was 1 or true.

Version 2.0.10 (October 8, 2025) helped people who type commands themselves: bash mode gained tab completion for shell commands.

The fate of slow commands changed in version 2.0.19 (October 15, 2025). Claude Code stopped killing long-running bash commands and began moving them to the background automatically. The environment variable `BASH_DEFAULT_TIMEOUT_MS` customized this behavior.

Containment arrived last. Version 2.0.24 (October 20, 2025) released a sandbox mode for the BashTool, and the platforms named for it were Linux and Mac. That release also added teleport support in the Web-to-CLI direction, from Claude Code on the web to the command-line interface.

Running `claude --version` shows the installed version, which can be compared with these numbers.